**Q: My understanding is that asset-comps analyses can use [1], [2] style references, but only in a handful of situations. Is that correct?**

Yes. The asset-comps writing style guide in anthropics/life-sciences allows numbered reference lists only in four cases:

- The same source is cited 5 or more times, so it is defined once and referenced by number.
- Multiple sources support a single claim.
- The URL is over 150 characters and would break reading flow.
- The cited item is a licensed database record with no public URL.

The last case has extra requirements. The Sources list gives the database name, the record ID and the access date, and the text itself says that the figure is licensed data.